Oluwaseun maintains an in-house chat client that already connects to Model Context Protocol (MCP) servers. Users ask why interactive panels that appear in Claude Desktop don't show up in his client. He has been inferring the behavior from sample apps, but he needs the formal rules to implement support himself.

Those panels are MCP Apps, the MCP extension for interactive UI applications, and an app renders only in an MCP host that supports the extension. The document written for implementers like Oluwaseun is the MCP Apps technical specification. It is stored in the `modelcontextprotocol/ext-apps` GitHub repository under `specification/2026-01-26/apps.mdx`, readable at https://github.com/modelcontextprotocol/ext-apps/blob/main/specification/2026-01-26/apps.mdx. MCP Apps is under active development, and problems he encounters while implementing it can be reported as issues on that same repository.